**Our finance folks noticed that yesterday's number from the Claude cost analytics endpoint changed overnight. How fresh is this data, and can we book from it?**

Data in the Usage and Cost Analytics API (beta) usually arrives within 4 hours, but it can take as long as 24, so a recent day may still be filling in. Every response includes `data_refreshed_at`, which marks the point up to which the data is complete. For stable results, keep a `data_refreshed_at` value from an earlier response and set `ending_at` at or before it.

For bookkeeping, rely on the invoice. Even a month that has closed can still be revised in the analytics data, so the invoice is the place to read what you were billed.